Before cleaning up old configuration, an operations analyst at a payments startup wants proof of whether one consolidation rule in TRES Finance ever did any work. The `tres-rollup-rules` skill in the TRES Finance plugin for Claude Code answers this by counting the rollups, the aggregated entries, that the rule produced:

```graphql
subTransaction(type_In: ["rollup","rollup_fee"], typeId: "<rule_id>")
```

Here `typeId` means the rollup rule's id only because it is paired with a rollup `type`. Counting output matters because a running rule has already absorbed its pool, so few live sub-transactions still match it. The skill treats a rule as ineffective only when two conditions both hold: it has produced about nothing, and it matches about nothing now. A rule with many past rollups and few current matches is working.